The `k12-lesson-plan-creation` skill in Anthropic's anthropics/k12-teacher-skills repository gives Claude a priority order for questions when key information for a science lesson is missing: (1) grade level, (2) topic or standard, (3) unit position if it is helpful context, and (4) state if it cannot be inferred. Everything else is to be inferred. Three defaults are applied silently: NGSS (Next Generation Science Standards), a 45–60 minute lesson, and universal access design.